**Five mistaken beliefs about MCP tunnels in Claude Enterprise**

These corrections apply to research preview tunnels only on release 3.0.0 or later.

**"If the browser sign-in worked, OAuth is fine."** A member can finish signing in while the connector stays unconnected. Usually Claude can't reach the token endpoint. Route the authorization server through the tunnel so that the token exchange uses it, and have members connect again once the fix is complete.

**"`relay authenticated` is good news."** When the line repeats in the tunnel client's log, the client may have been refused at the tunnel's limit and be waiting. Look for `relay reports this tunnel at capacity`, leaving off `--since`, because that line is logged only in about the first minute of the wait. On Helm, an older one from a pod at `2/2` under `READY` needs no action.

**"Every host renews its own server certificate."** An added Docker Compose host never renews. It copies the new certificate from the first host, which renews first if its certificate is also due. A certificate from the setup component is renewed in the cluster or on the first host, and a certificate that you issue is yours to renew.

**"Any cosign error can be fixed locally."** Only `tuf refresh failed` and `no signatures found` have local fixes. For any other error, or for `no signatures found` that survives checks of the cosign version, address and digest, contact your Anthropic account team. Leave the chart or image uninstalled.

**"An immediate second failure means the Argo CD cleanup failed."** After you clear a failed setup sync, the next sync can fail at once with the first sync's message, so sync once more. If an object stayed after deletion, remove its `argocd.argoproj.io/hook-finalizer` finalizer before the new sync, for example with `kubectl edit`.